**Where the Microsoft Entra ID token comes from: Python, TypeScript, Java and Ruby clients for Claude in Microsoft Foundry**

Microsoft Entra ID is one way to authenticate calls to Claude in Microsoft Foundry. What a project installs for it depends on the language of the Anthropic SDK, and these four languages show two patterns.

**Pattern one: add the Azure Identity library.** Python uses the main Anthropic SDK, and TypeScript uses a package made for Foundry. In both, the second line is the Entra ID addition.

```bash
# Python
pip install -U "anthropic"
pip install azure-identity

# TypeScript
npm install @anthropic-ai/foundry-sdk
npm install @azure/identity
```

Java belongs here too. A Maven build declares `anthropic-java` and `anthropic-java-foundry`, both under groupId `com.anthropic` and both at version 3.27.0 in the documented example. Entra ID then calls for a third dependency, `com.azure:azure-identity`, taken at the latest version on Maven Central.

**Pattern two: pass a token provider.** Ruby installs one thing:

```bash
bundle add anthropic
```

To use Entra ID, the Ruby app hands the client a token provider, which supplies the tokens. The documented provider obtains them from the Azure CLI, so a machine running that provider must have the Azure CLI installed.

**The Azure CLI's two roles.** As a general prerequisite for Claude in Microsoft Foundry, the CLI is optional: it is a way to get Entra ID tokens with `az account get-access-token`. For a Ruby app built on the documented provider it becomes a requirement.